**Headers for a Claude-generated file metadata request**

Building a request for the metadata of a file that the assistant produced through tool use involves a short list of headers. For `GET /v1/compliance/apps/chats/generated-files/{claude_gen_file_id}` in the Claude Compliance API, one string header is listed as optional and the other is listed as a plain string. The optional one is `x-api-key`. The other is `anthropic-version`, which in curl can be sent like this:

```bash
-H 'anthropic-version: 2026-10-21'
```